A probabilist asked an automated system to strengthen a known bound. A special case was proved early, many rounds remain, and he wonders whether the run can go on to the general case.

It can. The math-proof plugin's siege skill (`/math-proof:siege`) lets its judge sub-agent raise the goal once the current goal is PROVED and a more significant result, meaning a stronger statement or the general case, looks within reach of the remaining rounds.

The judge writes the raise in the claims ledger as an OPEN `[GOAL]` line with locator `roundN_plan`, N being the current round's number. A raise is always OPEN; the judge must never write a PROVED `[GOAL]` line claiming more than the result files prove.

Had he posed a fixed claim instead, things would differ. When the problem posed the claim and it is proved as posed, there is nothing to raise to, and the judge concludes.